**The agent missed the end of a log**

Your tool returned a long build log, the failure was in the last lines, and the agent never mentioned it. Nothing warned you of a problem. On self-hosted Claude Managed Agents, this fits a known behavior, in which lengthy text is shortened with no notice when it arrives in a custom tool result. Have the tool extract the lines that matter, so the result holds just what the agent requires.